**Q: I edited a file in the Code tab of Claude Desktop on third-party (3P), forgot to save, and quit the app. I figured quitting wipes unsaved edits. Is my change lost?**

It may have survived. In Claude Desktop 19.28495.1 or later, the `Local Storage/` folder in the application-data directory (the `Claude-3p` folder) can hold the text of a file that you edited in the **Code** tab and didn't save, so that the edit survives a quit.

The edit has a time limit. It expires after 14 days, and the app deletes the expired edit the next time the app starts. Until that start, the text can remain in `Local Storage/` past the 14 days.